**Troubleshooting questions for the Chat SDK × Managed Agents quickstart**

These answers cover `managed-agents/chat-sdk` in anthropics/claude-quickstarts, a browser research analyst that uses Vercel's Chat SDK web adapter and Claude Managed Agents sessions.

**Why does `/api/history` return 404 for a conversation?**
The ID did not pass `ownedSession()` in `src/managed-agents.ts`, the gate on every session-touching route. An ID has to look like an ID, resolve, belong to the quickstart's agent and be unarchived. `runTurn` refuses a turn on the same grounds. Forks should leave this function in the path of any client-supplied conversation ID.

**Can the handler return early and finish in the background?**
Not on web. `src/bot.ts` awaits the turn because returning closes the response stream, the only channel available for the reply. The Slack and WhatsApp adapters need the reverse: a webhook acknowledgment within seconds and a later post through the platform's API.

**Why do messages appear whole instead of token by token?**
This happens when the organization lacks session streaming or the `@anthropic-ai/sdk` version lacks `event_deltas`. The event loop then receives only buffered events and posts each in full, which is the intended degraded path.

**Why doesn't tool progress arrive in the chat stream?**
Version 1 of the web adapter has no tool or data parts. Progress events (`agent.tool_use` with a short input hint, `agent.tool_result`, `agent.thinking`, `span.model_request_start`, retries) go through `TurnHooks.activity`, and `src/app.ts` serves them per thread at `GET /api/activity?conversation=...`, which the page tails with an `EventSource` during a turn.

**Why does a tab opened mid-turn miss earlier activity?**
The feed keeps nothing, so a late tab gets only what happens after it attaches.

**Why is no reasoning text shown?**
`agent.thinking` is start-only. Managed Agents reports that the model is reasoning without reporting the content.